A school district's communications officer has a list of small chores that return every week. She sends a status note on Fridays, works out what she missed each Monday, prepares for meetings, and sorts her inbox. None of these chores has ever seemed large enough to justify buying or building dedicated software, so she does them all by hand.

Anthropic's Claude Cowork product guide addresses this kind of work directly. It says that with Claude Cowork, recurring work that never justified its own tool happens in the background, and it names Friday updates, Monday catch-ups, meeting prep and inbox triage as examples. The guide ties this to Claude Cowork reading the user's folders and being connected to their apps, so the officer would start by setting up that access.